Telling the Claude API which workspace a request belongs to becomes necessary under one condition for users of the Anthropic PHP SDK: the API key is a personal or service account key whose scope is the organization. The workspace can be selected on each request through an SDK option, and its ID travels in a request header named `anthropic-workspace-id`. API keys are not the only way to authenticate from PHP, since Workload Identity Federation is supported too.